**Troubleshooting guide: navigation that breaks at some screen widths**

Anthropic's article "Build responsive web layouts" (October 10, 2025) gives a sequence for repairing responsive navigation.

*Where does it break?* Open the browser's responsive mode and identify the exact viewport width at which the navigation fails. This step comes before any change to the CSS.

*What is the symptom?* Three issues are common, according to the article:

- Navigation items wrap unexpectedly.
- Menu text has insufficient space.
- Dropdown menus extend beyond the viewport boundaries.

*What is the cause?* The right solution depends on whether the navigation has too many items, has items that are too wide, or sits in container constraints that don't flex properly.

*Which fixes are available?* Asked to analyze the navigation structure, Claude can suggest approaches such as these:

- Converting to a hamburger menu with a breakpoint, meaning a viewport width at which the styles switch.
- Adjusting padding and font sizes so that items don't wrap.
- Restructuring the navigation hierarchy to reduce the horizontal space it requires.

*Why does a given layout method work here?* Claude.ai can do more than generate code; it can be asked to explain an approach. The article suggests trying "Why use flexbox with flex-wrap instead of CSS Grid for this navigation?" It says Claude.ai responds by laying out the trade-offs, including browser support considerations, layout flexibility and when each method makes sense for a specific use case, so that the developer learns the principles and does not only copy a pattern.